**Does the scvi-tools skill in Anthropic's bio-research plugin only ship command-line scripts, or is there something I can import into my own Python code?**

There is an importable module. The scvi-tools skill, part of the bio-research plugin in the GitHub repository anthropics/knowledge-work-plugins, includes `scripts/model_utils.py`, which provides Python functions meant for custom single-cell workflows. It offers seven functions: `prepare_adata()`, `train_scvi()`, `evaluate_integration()`, `get_marker_genes()`, `save_results()`, `auto_select_model()` and `quick_clustering()`. They sit alongside the skill's command-line pipeline scripts, such as `prepare_data.py` and `train_model.py`, in the same `scripts/` folder. Between them, the functions cover data preparation, model suggestion, training, integration metrics, clustering, marker extraction and saving output.